Some tasks on Claude Platform concern the organization itself and involve no conversation with Claude: changing a member's role, sending an invite, adding someone to a workspace, managing API keys or service accounts, reading rate limit, usage and cost reports, or configuring workload identity federation (WIF) and customer-managed encryption keys (CMEK). All of these go to the Admin API at `https://api.anthropic.com/v1/organizations/*`. Two things go elsewhere: sending messages, and end-customer user profiles, which have their own API.